Nobody at a toy manufacturer can say for certain how many Claude organizations the company has. Marketing uses claude.ai, the app team builds in Claude Console, and a developer writing a cost-center lookup tool is piecing the answer together from chat threads.

`GET /v1/compliance/organizations` in the Compliance API settles it. The endpoint returns every organization that the Compliance Access Key covers, Claude Console and claude.ai alike, oldest first by `created_at`. The key needs `read:compliance_org_data`.

```bash
curl --fail-with-body -sS \
  "https://api.anthropic.com/v1/compliance/organizations" \
  -H "x-api-key: $ANTHROPIC_COMPLIANCE_ACCESS_KEY" \
  -H "anthropic-version: 2026-10-21"
```

Records in the `data` array have four fields:

```json
{
  "uuid": "5a1b2c3d-4e5f-6789-abcd-ef0123456789",
  "name": "Acme API",
  "created_at": "2025-07-15T14:30:00Z",
  "organization_type": "claude_platform"
}
```

The `limit` and `page` query parameters control paging. While `has_more` is `true`, send `next_page` back unchanged as `page`.